**Q: For a slash command I distribute through a marketplace, the idea is to log usage per user so I can follow up with whoever hit a failure. That's what the plugin-dev guidance recommends, right?**

No, it points the other way. The marketplace-considerations reference in the plugin-dev plugin's command-development skill suggests tracking four things to improve a Claude Code slash command: the most common arguments, failure rates, average execution time and user satisfaction scores. It pairs that list with three privacy-preserving conditions. The data should contain no personally identifiable information, it should consist of aggregate statistics only, and a user's opt-out should be respected. So you could learn how often the command fails overall, but records tied to an identifiable person fall outside what the reference describes.